**Small toolset or large toolset: two different answers**

An agent whose tool schemas add up to about 3K tokens and an agent whose schemas run far past 10K tokens need different treatment in a Claude API cost pass. The small one is best left alone, because under roughly 10K schema tokens an extra search step only adds overhead. For the large one, where numerous or bulky schemas drive the spend, the feature to reach for is tool search with `defer_loading`.